After you push a fix for a plugin, the validation report in the Claude plugin directory's developer portal still shows the old findings. Each report is tied to the one commit that validation read, so later pushes leave it as it was. You need a fresh report that is free of findings with the **Blocks** result before going on to submit. To get it, return to the **Source** step of the form you already started and select **Re-validate**.